**Q: What top-level fields come back when I GET an environment from the Claude API? I'd like to sketch my parser before making a call.**

The example 200 response for the beta Get Environment endpoint (`GET /v1/environments/{environment_id}`) has ten top-level fields: `id`, `archived_at`, `config`, `created_at`, `description`, `metadata`, `name`, `type`, `updated_at` and `scope`. These are the example's values for the nine fields other than `config`:

```json
{
  "id": "env_011CZkZ9X2dpNyB7HsEFoRfW",
  "archived_at": null,
  "created_at": "2026-03-15T10:00:00Z",
  "description": "Python environment with data-analysis packages.",
  "metadata": {},
  "name": "python-data-analysis",
  "type": "environment",
  "updated_at": "2026-03-15T10:00:00Z",
  "scope": "organization"
}
```

The example ID carries the prefix `env_`, `archived_at` is null, `type` is `"environment"` and `scope` is `"organization"`. The tenth field, `config`, is a nested object holding the environment's networking and package settings.